Some protections in Anthropic's litigation-legal plugin are meant to survive profile edits. The `[verify]` tags on cited authorities, source attribution tags, the privilege header on matter outputs and the FRE 408 / privilege gate on `/demand-draft` are load-bearing and are not to be removed. The "do not file without attorney review" framing and the `[review]` flag are named as load-bearing too. Claude is instructed to flag any degradation of these guardrails by `/litigation-legal:customize`, a skill in the claude-for-legal GitHub repository.